# Troubleshooting odd-looking reference lists from Claude API citations

These entries cover Python applications that display the citation objects returned by the Claude API when a document is sent with `"citations": {"enabled": True}`. Each citation includes `cited_text` (the passage quoted from the document) and `document_title`.

**A quoted passage breaks across lines or has gaps.**
The `cited_text` field can carry the document's line breaks. A PDF citation in the Claude Cookbook, for instance, contains `\r\n` in mid-sentence. Flatten it before display:

```python
cited_text = citation.cited_text.replace("\n", " ").replace("\r", " ")
cited_text = " ".join(cited_text.split())
```

The first line turns newlines and carriage returns into spaces, and the second collapses the doubled spaces this can leave behind.

**The same quote is listed under two numbers.**
Your code is probably assigning a fresh number to every citation object. Track what has been seen with a dictionary whose key combines the title and the text, and reuse the stored number on a repeat:

```python
doc_title = citation.document_title
citation_key = f"{doc_title}:{cited_text}"
if citation_key not in citations_dict:
    citations_dict[citation_key] = citation_counter
    citation_counter += 1
citation_num = citations_dict[citation_key]
```

Since the title is part of the key, identical wording in two differently titled documents still receives separate numbers.

**Some paragraphs have no marker at all.**
This is expected. Only some text blocks carry citations, so check `hasattr(content, "citations") and content.citations` and output the rest as plain text.

**No citation points at a diagram in my PDF.**
Images in a PDF are processed, but citations are limited to text content at this time. Changing the rendering code will not produce a reference to the picture.